**Preparing a fleet before changing the provider centrally**

Darius runs IT for a regional retailer, where some store laptops haven't been updated lately. He wants to move all staff to the company's Claude Platform on AWS workspace through the Enterprise Admin Console without discovering a typo when everyone opens the app.

Three steps come before he edits the Claude Desktop on 3P connection in the console. First, he updates every device to Claude Desktop 19.9903.0 or later. Second, he allows network access from the devices, so that the firewall permits the Claude Platform on AWS hosts. Third, he prepares AWS sign-in, an AWS profile, or a helper script, and tests the connection in the app on a device that the console doesn't manage, using **Test connection** under **Developer > Configure Third-Party Inference…**. An API key isn't among the choices, because the console doesn't store API keys.